Students may wonder whether the AI skills they learn will still apply as the technology changes. The AI Fluency for Students course on Claude Academy teaches a set of competencies that keep their relevance however AI develops. They are the 4Ds of the AI Fluency Framework, also called the 4D Framework: Delegation, Description, Discernment and Diligence.